Two teams on Google Cloud can have different experiences sending Claude the same image. One uses it in both Messages API calls and Claude Managed Agents sessions, with any model and the same availability the Claude API has. The other has only the Messages API listed, must base64-encode the image, and works under a request size limit below the Claude API's. The first team is on Claude Models on Google Cloud (Anthropic managed), and the second is on Claude Models on Google Cloud (Google managed).